**A sample thinking bill for Claude Opus 5.5**

*Could someone walk me through real numbers? Say Claude Opus 5.5 on the Claude API reads a 2,000-token prompt, reasons for 3,000 tokens, then answers in 500.*

Claude Opus 5.5 costs $4 per million input tokens and $20 per million output tokens, in USD. Thinking, the reasoning step, is charged at the output rate.

- The 2,000-token prompt is input and costs $0.008.
- The 3,000 thinking tokens are output and cost $0.06.
- The 500-token answer is output and costs $0.01.

Together these come to $0.078, with thinking the biggest item. If the conversation continues, the 3,000 thinking tokens return as input on the next turn, alongside the original prompt and the answer.